A follow-up request that passes along the container id from the previous response is one of two settings that Java code makes for programmatic tool calling on the Claude API. The other setting sits on the tool itself, which lists code execution as an allowed caller. No beta path is involved, so both requests use `client.messages()`. The key types are `Tool`, `ContentBlockParam` and `CodeExecutionTool20260120`.

```java
.container(response.container().get().id())                     // follow-up request
.addAllowedCaller(Tool.AllowedCaller.CODE_EXECUTION_20260120)   // tool definition
```